A ski resort's operations agent checks lift status before it answers guests, and some mornings one lookup simply freezes. The developer wants the agent to hear about the failure quickly instead of waiting in silence.

The agent runs on Claude Managed Agents (beta) with a self-hosted worker, the process that claims a session's work and runs its tool calls. The lift system is a wrapped MCP (Model Context Protocol) server, which the worker's code reaches through an MCP client. The fix is a timeout on that MCP client. Without one, a hung call becomes an error tool result only when a backstop fires. In Python and in Go, the backstop is the worker's tool call limit, at 325 seconds. In TypeScript, it is the MCP SDK's default request timeout, at about a minute. A client timeout shorter than the backstop ends the wait sooner.